**Delete a Message Batch on Claude Platform on AWS**

On Claude Platform on AWS, Delete a Message Batch is a DELETE request signed with AWS SigV4 and sent to a host that includes the AWS Region:

```bash
curl https://aws-external-anthropic.$AWS_REGION.api.aws/v1/messages/batches/$MESSAGE_BATCH_ID \
    -X DELETE \
    -H 'anthropic-version: 2026-10-21' \
    --aws-sigv4 "aws:amz:$AWS_REGION:aws-external-anthropic" \
    --user "$AWS_ACCESS_KEY_ID:$AWS_SECRET_ACCESS_KEY" \
    -H "x-amz-security-token: $AWS_SESSION_TOKEN" \
    -H "anthropic-workspace-id: $ANTHROPIC_AWS_WORKSPACE_ID"
```

The `--aws-sigv4` option signs the request, `--user` passes the access key ID and secret access key, and two headers carry the session token and the workspace ID. Only a batch that has finished processing can be deleted, so cancel an in-progress one first.